Amara runs Claude Code from checkouts whose folder paths change with each build. Claude Code derives its storage folder from the working directory path, and she has been renaming those folders by hand to keep her history in one recognizable place.

Claude Code v2.1.234 or later offers `CLAUDE_CODE_PROJECT_DIR_NAME` for this. It chooses the name of the directory under `projects/` where that session's transcripts and auto memory are stored, replacing the path-derived name.

Two conditions apply. First, it works only together with `CLAUDE_CONFIG_DIR`; when that variable is unset, Claude Code ignores the name. Second, Claude Code reads it only from the environment that `claude` is started from, never from the `env` block of a settings file. Amara therefore puts both variables on the launch command:

```bash
CLAUDE_CONFIG_DIR=/home/amara/.claude-builds CLAUDE_CODE_PROJECT_DIR_NAME=builds claude
```